"Block all desktop extensions" is an option on the Enterprise plan that appears under the desktop extension allowlist switch in Claude Desktop, at Organization settings > Connectors on the "Desktop" tab. Choosing it turns off installed desktop extensions, even those that the organization has put on its allowlist, and stops new installs. The allowlist, which Owners and Primary Owners manage, is the list of extensions that the organization permits.